# How to keep an MCP server connection open with mcpdo

Each `--cli` invocation of the MCP Inspector connects to the server again. That gets in the way when the work spans many calls: a multi-step flow over one session, a log you want to watch, or an agent that uses a server's tools mid-session. The `mcpdo` command keeps the connection for you.

**1. Connect.**

```bash
mcpdo connect my-server
```

A background daemon holds the connection. It starts automatically, so there is nothing to launch first. On a shared machine, read about the mcpdo connection daemon before using it.

**2. Run commands against the connection.** Prefix the connection name with `@`:

```bash
mcpdo @my-server tools/call --task start_job size:=large
mcpdo @my-server tools/call get_job_report
mcpdo @my-server logging/tail
```

The first call is task-augmented on a legacy connection and does not return until the task finishes. The second is an ordinary tool call. The third is long-lived, and Ctrl-C stops it.

A connection handles a single call at a time. If another shell sends a command to `@my-server` while a call is in progress, that command waits for its turn.

**3. Disconnect.**

```bash
mcpdo disconnect my-server
```

About a minute after the last connection closes, the daemon exits by itself.

**After upgrading the Inspector.** A daemon left running from the previous release is refused with `daemon_version_mismatch`. Stop it, and the next command brings up a fresh one:

```bash
mcpdo daemon stop
```